Four minutes after asking for a roundup of open items before a conference, event planner Dana has heard nothing from Slack. She assumes the request died and is about to send it again.

She should open the thread first. Claude Tag, Claude working inside Slack channels, answers a longer task with a checklist as its first reply. The checklist is a live task list that Claude edits in place as it works. Slack does not send notifications when a message is edited, so the thread can look frozen while the list keeps moving.

A quiet thread usually means Claude is mid-task, not stuck. If Dana sees items checked off since she last looked, the work is progressing, and the result will be posted in that same thread. Silence that lasts well past what the task should need is different, and it points to a stuck session.